Migrating to Claude Sonnet 5 (`claude-sonnet-5`), launched June 30, 2026, involved three behavior changes on the Claude API. First, adaptive thinking became on by default. Second, manual extended thinking, the form that sets a token budget and was already deprecated on Claude Sonnet 4.6, was removed. This setting returned a 400 error:

```
thinking: {type: "enabled", budget_tokens: N}
```

Third, giving any of the sampling parameters `temperature`, `top_p`, or `top_k` a non-default value also returned a 400 error.